Any token that an `ant` CLI profile issues for the Claude API carries all of that profile's OAuth scopes, so routine model calls from a profile holding `org:admin` would travel with administrative privilege. Splitting the work avoids this: everyday inference on an unprivileged profile like `default`, privileged tasks on a separate one like `admin`. Pick one using `--profile` or `ANTHROPIC_PROFILE`. To check the contents of the token now in use, run `ant auth status`.